**We call Claude Opus 5 through bedrock-runtime. Can we put our customers' requests under Enterprise Frontier Safeguards there?**

Claude Opus 5 isn't on the supported list for that platform. On Amazon Bedrock (bedrock-runtime), Enterprise Frontier Safeguards (EFS) for customer traffic lists just Claude Fable 5.2, Claude Fable 5.1 and Claude Fable 5, in beta on the Messages API. The list has no Opus, Sonnet or Haiku entries. EFS for customer traffic is what lets a company serving Claude hold its eligible customers' safety data in its own bucket or the customer's. To offer it on bedrock-runtime, plan around one of those three Fable versions. Claude Opus 5 is supported for EFS on the Claude API and Claude Models on Google Cloud (Anthropic managed).